**Is a token for my MCP server hidden from the CDN when I send it to Anthropic?** I assumed yes, since our Claude Enterprise MCP tunnel is encrypted.

That assumption is wrong. Anthropic's content delivery network (CDN) can read a credential that you send to Anthropic, whether it's a token for your MCP server or an OAuth client secret. The tunnel's TLS session doesn't prevent this, because it protects only the hop from Anthropic to your proxy. On that hop, a CDN that only forwards or logs traffic can't read the requests or the credentials in them. Handing a credential to Anthropic isn't part of that hop, so the session gives it no cover.